Claude Design is Anthropic's product for turning an idea into a visual. A user describes what they need, and Claude builds a first version that is on brand. From there the user refines the result, shares it, or hands it off to other tools they use. The Claude Design product page gives two sample uses: converting a proposal into an on-brand one-pager that a prospect would want to open, and turning a rough idea into a clickable flow that a team can react to before anyone writes a spec.